**Which app version works with the newer model families?**

A cloud administrator at a biotech company manages Claude Desktop as a third-party (3P) deployment. A research team asks to use Fable models, and one lead also asks about Mythos. Some laptops are still on a build from early June 2026, so the administrator needs to know the version to require.

Claude Desktop v1.11847.5 (2026-06-09) is the release that added support for the Fable model family in third-party deployments. It added support for Mythos too, with a condition: Mythos is supported where the organization has access to it.

The administrator therefore updates the older laptops to v1.11847.5 or later. For the lead's request, updating the app is not enough by itself, so the administrator also confirms that the company has access to Mythos.